`replacesBuiltinTools` lets a managed MCP server in Claude Desktop on 3P replace web fetch with one of its own tools. With that setting on a `managedMcpServers` entry, rules and hooks are written on `WebFetch`. One requirement falls on the server's tool: beside a `domain:` deny or ask rule, the tool must return `destination_url` in its structured content.